For a drug the route is a Pre-IND meeting, and for a medical device it is a Q-Submission. Those are the two forms of FDA Pre-Submission meeting that have to come before a clinical study begins, according to the README of the Clinical Trial Protocol skill, the Claude Code skill in anthropics/healthcare that drafts preliminary protocols for both devices and drugs.